Deleted projects are among the claude.ai projects for which the Admin API's project tag endpoints return a `404` error. After deletion, those endpoints can't read the project's tags (cost-reporting labels such as `cost_code` set to `CC-2075`) and can't change them. Archiving has a different effect, since an archived project's tags can be read and set like those of any other project. The endpoints are a beta feature for eligible Claude Enterprise organizations.